An access token printed by `gcloud auth application-default print-access-token` can authenticate the deletion of a Managed Agents session resource. The token goes in the `Authorization` header as a Bearer value, next to the version and beta headers, while the project and workspace IDs sit in the URL path.

```bash
curl https://claude.googleapis.com/v1/projects/$ANTHROPIC_GOOGLE_CLOUD_PROJECT/locations/global/workspaces/$ANTHROPIC_GOOGLE_CLOUD_WORKSPACE_ID/invoke/v1/sessions/$SESSION_ID/resources/$RESOURCE_ID \
    -X DELETE \
    -H 'anthropic-version: 2026-10-21' \
    -H 'anthropic-beta: managed-agents-2026-04-01' \
    -H "Authorization: Bearer $(gcloud auth application-default print-access-token)"
```

That request is the Google Cloud (Anthropic managed) version of the Claude API's beta Delete Session Resource call.